**Can people sign up for my app with their Claude account when they add my MCP connector?**

Yes, if you add Claude as a sign-in option for your connector. When a Claude user adds your MCP connector in Claude, they can create a new account in your application with their Claude account. Someone who already has an account with you can link it to their Claude account instead. The Claude account then keeps working as a login, so the person can use it to sign back in later.

Two conditions apply. The sign-in option is in beta, and it is meant for remote connectors that have a Verified listing in the Connectors Directory. You set it up with an OAuth app in the Claude Console.